**Q: I can see Claude Code heading slightly off course, but I don't want to kill the command it's running. Do I have to wait until the whole turn ends to say something?**

No. Type your correction and press `Enter` while Claude is still working. Claude isn't stopped, and your message appears in the conversation marked as queued. If Claude is in the middle of running tool calls, it reads the message as soon as those calls finish. That happens within the same turn, and Claude adjusts before taking its next step.

This differs from pressing `Esc`, which halts Claude immediately and cancels the running tool call. Use a queued correction when you want the current calls to complete.